# How to check your setup before upgrading to Claude Code 2.1.352

Version 2.1.352 of Claude Code changed or removed several things that alerts, wrappers, hooks and proxies may rely on.

1. **Update the self-hosted runner's alerts.** The log text changed, and Anthropic marks the change as breaking. The phrases `may be severed` and `NOT reaching the child` are gone. Look for `WARNING` lines with `NOT delivered` or `never acked`.

2. **Review the runner's wrapper.** In a second breaking change, `EnterWorktree` with workspace trust refuses a submodule or a repository that the session didn't start with. Use `cd`, or add `--add-dir <path>` in the wrapper.

3. **Find any XAA sign-in for MCP servers.** The experimental `CLAUDE_CODE_ENABLE_XAA` sign-in was removed, which covers `claude mcp xaa`, `--xaa`, `oauth.xaa` and `xaaIdp`. Those servers now use normal OAuth sign-in in `/mcp`.

4. **Check proxy rules.** They should match the prefix `/v1/messages`. Some model requests from Pro, Max and Ultra sessions with custom certificate or TLS settings now go to paths under `/v1/messages/`. The changelog announced that all paid subscriptions behind a proxy or custom CA will follow on January 5, 2027 or later.

5. **Read your `PostToolUse` hooks.** On Bedrock, Vertex and Foundry, or with telemetry off, a command over a minute old moves to the background when a subagent has a message. This does not happen in `claude -p` or on self-hosted runners. The hook sees an empty success with no output for such a command. `CLAUDE_CODE_DISABLE_BACKGROUND_TASKS=1` prevents this, but it turns off all background tasks.